An SRE named Lin wants a dashboard panel showing which Claude Code sessions on her company's runners are working and which are just sitting there.

Each runner in a Claude Code self-hosted environment (public beta on Team and Enterprise plans) serves Prometheus metrics, and the one she needs is `claude_code_self_hosted_runner_session_idle_seconds`. It has one series for each session the runner holds. The value is `0` while the session is busy, and otherwise it counts the seconds since the session went idle.

Two edge cases matter for her panel. A runner that answers but shows no series for this metric holds no session at all. A runner whose metrics don't answer may have had its process exit, so Lin should treat silence differently from an empty result.